**Cheat sheet request: credential option names for the Claude Platform on AWS client, per SDK language.**

In Python, the options are `api_key`, `aws_access_key`, `aws_secret_key` and `aws_profile`. The other SDKs' clients, in beta like Python's, name them this way:

| SDK | API key | Access key | Secret key | Profile |
| --- | --- | --- | --- | --- |
| TypeScript, PHP | `apiKey` | `awsAccessKey` | `awsSecretAccessKey` | `awsProfile` |
| Go | `APIKey` | `AWSAccessKey` | `AWSSecretAccessKey` | `AWSProfile` |
| Java | `.apiKey()` | `.awsAccessKey()` | `.awsSecretAccessKey()` | `.awsProfile()` |
| C# | `AwsClientOptions.ApiKey` | `AwsClientOptions.AwsAccessKey` | `AwsClientOptions.AwsSecretAccessKey` | `AwsClientOptions.AwsProfile` |
| Rust | `Auth::ApiKey` | `Auth::provider()` | `aws_credential_types::Credentials` | `Auth::Profile` |

Two cases trip people up. Ruby calls the secret key `aws_secret_access_key` where Python says `aws_secret_key`. Rust handles the access key pair through `Auth::provider()` together with `aws_credential_types::Credentials`.